**Q: Does Claude get any heads-up before its tool results are wiped, or does the clearing arrive unannounced?**

It depends on the model. When context editing (beta on the Claude API) and the memory tool are enabled together, there are two prompts to save. The memory tool tells Claude to save its progress as it works, and the API warns Claude to save important information as the context nears the clearing threshold.

Claude Opus 5.6 and Claude Sonnet 5.6 are the exceptions: the API doesn't send them that warning. On those two models, test whether Claude saves what it needs in time. If something needed from one tool's results gets lost, list that tool in `exclude_tools`; its results are never cleared, but they keep taking up context.